**Briefing: how payroll-prep delivers the run sheet**

The deliverable of the payroll-prep skill, from Anthropic's small-business plugin, is a validated run sheet listing each person's hours, pay and anomaly flags. Its format follows the owner's stored setting: Claude is told to check `Output preference` in the `## Business context` block and never to default to a markdown file.

- **Visual artifact.** This is the default. It is an HTML page in the house style, showing headcount, total gross and cash leaving the account as stat tiles. Each person occupies a row with hours and pay in tabular-nums, and every flag appears as a pill attached to the person it belongs to. When Gusto reports blockers, they receive a plain-English panel of their own.
- **Best for skill.** This preference also produces the visual artifact, since the owner approves the sheet person by person.
- **docx or md.** The same content arrives as a DOCX or markdown file.
- **notion.** Claude creates a Notion page via the connector, at a named destination, and never overwrites.
- **canva.** Claude creates a Canva Doc via the Canva connector. Each run gets a new design named with the date, and tables become lists.

If Notion or Canva is not connected, the skill has Claude use the visual artifact instead and explain that the missing connection is why.

One content rule applies in every format. Gusto and QuickBooks Payroll send employees' SSNs, dates of birth, home addresses and bank or card numbers in their payloads. Claude is instructed to read past them and not to reproduce them in the run sheet, in the chat or on any rendered page.